Time units differ between the two Datadog endpoints that fetch metric time series. Unix seconds for `from` and `to`, together with a `query` in metric syntax, go to `GET /api/v1/query`. Milliseconds go in a `timeseries_request` body, which can also hold several named queries and formulas at once; every query's `name` is referenced from `formulas[]`, and a formula of `{"formula":"<name>"}` simply passes that query through. That newer endpoint is `POST /api/v2/query/timeseries`. Both appear in the datadog-api skill's reference in Anthropic's claude-tag-plugins repository.